A developer building a release-notes generator asks the model to summarize `pyproject.toml` and `README.md`, and plans a home-made splitter that would send a separate request for each file so the reads can happen together. On the Claude API with Claude Fable 5.1 (`claude-fable-5-1`), that splitter is usually unnecessary. When a request names several things to fetch, Claude Fable 5.1 usually issues parallel tool calls, meaning several `tool_use` blocks in one response.

The developer defines a `read_file` tool and names both files in a single message:

```python
messages = [
    {"role": "user", "content": "Summarize pyproject.toml and README.md."}
]
```

The application should be ready for more than one `tool_use` block per response. The exception is coding and computer-use loops where the next calls are only implied by the task; there Claude Fable 5.1 might issue one call per turn.